**How to pick up skills from colleagues on Claude Team and Enterprise plans**

A skill gives Claude specialized knowledge or a workflow. On Team and Enterprise plans, skills can reach you from other people in three ways. Organization owners can provision them for all users through organization settings, colleagues can share them with you if an owner has enabled sharing, and colleagues can publish them to the organization if an owner has turned on publishing. On every other plan, each person uploads skills to their own account.

**Install an organization skill from the directory**

1. In Cowork, click "Customize" in the left sidebar. In the new look, the item is called "Explore."
2. Click the "+" button to open the directory.
3. Open the Skills tab.
4. Find the skill and click "Install."

Toggling an installed skill off removes it from your sidebar. It stays in the directory, so you can re-enable it later.

**Handle a skill shared with you directly**

A directly shared skill appears in the Shared with you section of Customize > Skills and stays off until you toggle it on. You can toggle it off again at any time, or delete it from your list entirely.

**Review before enabling**

Skills may include third-party packages and software, or instruct Claude to install them. The most significant risks are prompt injection, in which Claude is manipulated into executing unintended actions, and data exfiltration caused by malicious package code or prompt-injected data leaks. Anthropic has implemented several mitigations, but you should install skills only from trusted sources. Review any skill from a less-trusted source, including one shared by a colleague, before enabling it. Read its bundled files, concentrating on code dependencies, resources such as images or scripts, and anything that tells Claude to connect to potentially untrusted external network sources.